**Opus 5.5, Sonnet 5.6, Sonnet 5.5, and Haiku 5.5: no Fable or Mythos thinking**

Claude Opus 5.5, Claude Sonnet 5.6, Claude Sonnet 5.5, and Claude Haiku 5.5 share one limit under preserved thinking: none of them reads a thinking block, the reasoning from an earlier turn, written by Claude Fable or Claude Mythos at version 5.2, 5.1, or 5. After a switch to any of the four, the API drops those blocks for the request, doesn't bill them, and returns no error for them. Leave the blocks in your history, since a model that can read them uses them again later.